An engineer is writing the account deletion flow for a marketplace that has both shoppers and sellers. She needs to know whose name each memory is kept under and which call removes it.

In the reference agents of anthropics/commerce-agents, the memory subject is the shopper's `user_id` or the operation's `merchant_id`, set by `memory_subject` in each role's `executor.py`. Four controls hold on every path without changing prompt or tool bytes: `memory_retention_days` (applied through `with_retention`), `MemoryStore.delete_fact`, `MemoryStore.clear` and `enable_memory`. The examples expose routes for reading and deleting memory through `install_memory_routes` in `examples/demo_common/memory.py`. For her task, the commerce-trust-safety skill of the commerce-builder plugin states that `clear` belongs in account deletion, so her flow calls `MemoryStore.clear`.